**Epiq Access: a plugin on the Claude marketplace**

Epiq Access is the name of a platform and also of the plugin that connects Claude to it. The plugin is listed on the Claude marketplace at claude.com, where it is summarized as "Secure, identity-aware access to the Epiq Access platform."

The listing makes its case in three claims. The first concerns decisions: the plugin is said to enhance decision-making by connecting to the project and support request metrics held in Epiq Access. The second concerns speed: a user is said to find data quickly by asking a question in natural language, meaning ordinary sentences, with no need to navigate the platform. The third concerns security. According to the listing, the plugin ensures data security and governance because it works with the same permissions and controls as Epiq Access itself.

Five tools are named in the listing:

- `get_my_applications`
- `get_my_projects`
- `get_my_support_tickets`
- `get_my_workspaces`
- `get_support_ticket_details`

Four of these names share the prefix `get_my_` and end in a kind of item: applications, projects, support tickets or workspaces. The fifth, `get_support_ticket_details`, is the only one without the word "my". Support tickets appear in two of the five names, while applications, projects and workspaces each appear in one.